**My mental model is that the Claude API rewrites the system prompt each time tool search finds something. Is that how deferred tools get in?**

That isn't the mechanism. Internally, tools marked `defer_loading: true` are left out of the system-prompt prefix. When Claude discovers one through tool search, the API appends a `tool_reference` block inline in the conversation. The block is a small pointer:

```json
{ "type": "tool_reference", "tool_name": "get_weather" }
```

Before passing the conversation to Claude, the API expands that pointer into the tool's full definition, taken from the `tools` array in your request. A discovered tool therefore arrives through the conversation, and you write no code for the expansion. Both search variants, regex and BM25, are available on Claude 4.5 and later models.